# The audio delegate in the Zoom plugin's Linux transcription bot

The Zoom plugin (partner-built/zoom-plugin in the GitHub repository anthropics/knowledge-work-plugins) includes a guide to building a transcription bot with the Zoom Meeting SDK for Linux. Step 5 of that guide handles meeting audio in a C++ class named `TranscriptionAudioDelegate`. The class inherits from the SDK interface `IZoomSDKAudioRawDataDelegate` and overrides callbacks through which raw audio arrives.

The lifetime of the class frames the connection to the transcription service. Its constructor calls `connect()` on the member `transcription_client`, and its destructor calls `disconnect()`.

The main work happens in `onMixedAudioRawDataReceived`, which receives the meeting's mixed audio as a pointer to an `AudioRawData` object. The guide reads four properties from that object:

- `GetSampleRate()` gives the sample rate, typically 32000 Hz.
- `GetChannelNum()` gives 1 for mono or 2 for stereo.
- `GetBufferLen()` gives the length of the buffer.
- `GetBuffer()` gives a `char*` that points to the audio data.

All four values go to the transcription client in one call, shown here without the optional debug write:

```cpp
void onMixedAudioRawDataReceived(AudioRawData* data) override {
    uint32_t sample_rate = data->GetSampleRate();  // Typically 32000 Hz
    uint32_t channels = data->GetChannelNum();     // 1 (mono) or 2 (stereo)
    uint32_t buffer_len = data->GetBufferLen();
    char* buffer = data->GetBuffer();

    transcription_client.send_audio(buffer, buffer_len, sample_rate, channels);
}
```

A second callback, `onOneWayAudioRawDataReceived(AudioRawData* data, uint32_t node_id)`, delivers audio per user, with `node_id` identifying the speaker. The guide marks it as optional and ties it to speaker diarization, the task of working out who spoke when. In the example its body holds only comments.